# Decision guide: what Claude Desktop offers your Claude for Government members

The **Claude Desktop home** setting on the Config pages of the Claude for Government Admin Console governs the home screen that members see and which of Chat, Advanced file analysis and Cowork come with it. Match your situation to one of these cases.

**Members should have Chat and nothing more from the home screen.** Pick **Chat only**, a choice added in release 2026.10.21.1. It provides Chat while leaving out Advanced file analysis and Cowork. The new home screen appears for this choice on Claude Desktop 2.2553.0 or later.

**You have made no home choice, with Chat on and Cowork off.** Release 2026.10.21.1 announced that members with **Chat in Claude Desktop** on, **Cowork in Claude Desktop** off and no **Claude Desktop home** chosen may be asked to relaunch from November 9, 2026 (UTC). Afterward they see the new home screen, and Cowork remains unavailable to them.

**A higher level enforces a setting that contradicts your choice.** Look for this conflict before relying on the choice. A breaking change in 2026.10.21.1 meant that members on Claude Desktop 1.52386.0 or later may lose Chat, Advanced file analysis or Cowork once they complete a required relaunch.

**Members keep Cowork, but scheduled tasks should not run.** Cowork can stay on. Release 2026.10.14.1 added **Scheduled tasks** under Config > Product availability, on by default. Switching it off stops scheduled tasks in both Cowork and Code, on Claude Desktop 2.110.0 or later.